`mcp__<server>__*` is the Claude Code permission rule pattern that matches every tool from one MCP server. For a server named `puppeteer`, the rule `mcp__puppeteer__*` covers all of its tools, and the bare form `mcp__puppeteer` does the same. A rule that spells out a tool's full name, `mcp__<server>__<tool>`, is narrower: `mcp__puppeteer__puppeteer_navigate` matches only the `puppeteer_navigate` tool of that server. This settings example allows the whole server:

```json
{
  "permissions": {
    "allow": ["mcp__puppeteer__*"]
  }
}
```